**I'm going to screen-share while running the Managed Agents security check. If it spots a key in my project, will the value be printed in the results?**

What it lists is file names only. Unless told otherwise, `/claude-api managed-agents-secure` (a subcommand of Claude Code's bundled `claude-api` skill, for Claude Managed Agents, which is in beta) searches the files in the current folder for text that looks like a secret key. For each match you see the name of the file and not the text that matched.

The search is on by default but optional: ask the skill not to do it. Since the check changes nothing, matching files are left untouched, and it's up to you to open them and decide whether they hold a real key.